Hypothesis testing, according to the statistical-analysis skill in Anthropic's Data Analyst plugin, is the tool for determining whether an observed difference is likely real or could be due to random chance. The skill lists three common scenarios. One is A/B test results: is variant B actually better than A? Another is a before/after comparison: did the product change actually move the metric? The third is a segment comparison: do enterprise customers really have higher retention?